**Hooks that inform Claude but can't block**

Some Claude Code hooks can give Claude information yet can't stop or decide anything. Their tool is `additionalContext`, placed in `hookSpecificOutput`. This describes hooks that run when a session begins or resumes, when a subagent starts, and after the session's model has changed: `SessionStart`, `SubagentStart`, and `PostModelSwitch`. The extra fields `sessionTitle`, `watchPaths`, `reloadSkills`, and `initialUserMessage` are also accepted by one of the three, `SessionStart`.